**Q: We run R&D at a mid-sized company and I've been asked to plan a Claude Science rollout. Is there a recommended order of steps?**

Anthropic's Claude Science product guide includes an adoption roadmap with three phases, and it says most successful rollouts will follow that sequence. First the team lays the foundation. Next it runs a pilot inside one or two computational groups. Finally it scales out across R&D. The guide's summary table labels these phases Foundation, Pilot and Scale.

The document-facing Claude surfaces, Claude Cowork and Microsoft 365, are not a separate fourth step. They come online alongside the three phases, as adjacent functions ask for them.